**A dashboard that asks on every refresh**

Lena, an operations analyst, built a live artifact in Claude Desktop on 3P (third-party) that pulls numbers from a connector. Lately it asks permission each time it calls the tool. She also sees Claude open an internal site she saved without asking, then stop for permission before reading it.

Both behaviors follow from her company setting `mcpPersistentAlwaysAllowEnabled` to `false`, which removes persistent "Always allow" approvals for MCP tools. In that state, live artifacts ask at every call unless the organization itself provides the server and sets the tool to `allow`. Lena can ask her administrator to provide the server and `allow` that tool.

The browser behavior is expected too. With the key off, Claude's built-in browser opens a saved private-network site unasked, but Claude asks before it reads or acts on that site.